Members of a climbing gym should be able to ask a chat assistant to book classes. The booking vendor's hosted tool server requires an OAuth login, and the gym's developer now has an access token in hand without knowing where Claude's request expects it.

With the MCP connector, a beta feature that links the Messages API to remote Model Context Protocol (MCP) servers, the token belongs inside the server's own definition, in the `authorization_token` field:

```json
{
  "mcp_servers": [
    {
      "type": "url",
      "url": "https://example-server.modelcontextprotocol.io/sse",
      "name": "authenticated-server",
      "authorization_token": "YOUR_ACCESS_TOKEN_HERE"
    }
  ]
}
```

The request also needs a matching `mcp_toolset` entry in `tools`, and the beta header for the feature is `mcp-client-2026-11-21`. The developer completes the OAuth flow before calling the API and refreshes the token as needed. For a detailed explanation of that flow, the place to look is the Authorization section of the MCP specification, version 2025-11-25.